**What Claude's text editor tool costs per request**

The text editor tool is an Anthropic-defined tool that lets Claude view, create and edit text files through the Messages API. Its billing works the way billing does for other tools used with Claude. Input and output tokens are charged at the standard rates of whichever Claude model handles the request, and the tool itself contributes a set number of additional input tokens on top of the base tokens.

For the `text_editor_20250728` version, that number depends on the model generation:

| Model | Added input tokens |
| --- | --- |
| Claude 4.7 and later models, Claude Mythos Preview | 974 |
| Claude 4.6 and earlier models | 745 |

Consider a team that moves an editing assistant from Claude Opus 4.6 (`claude-opus-4-6`) to Claude Opus 4.7 (`claude-opus-4-7`) while keeping `text_editor_20250728`. The tool's overhead rises from 745 to 974 input tokens, a difference of 229 tokens per request. Those tokens are priced as input for the model now in use.

The text editor can share a request with other Claude tools, and two checks apply when it does. First, the version of each tool should match the model being called. Second, the token estimate should cover the additional usage of all tools included in the request. The 974 or 745 figure describes only the text editor, so a request that lists further tools needs their overhead added to it.